A backend service that automates work on a Zoom account, with no person signing in, needs an access token it can request on its own. It sends one POST that carries the account ID in the query string and authenticates with the app's client ID and secret:

```bash
POST https://zoom.us/oauth/token?grant_type=account_credentials&account_id={ACCOUNT_ID}

Headers:
Authorization: Basic {Base64(ClientID:ClientSecret)}
```

The zoom-oauth skill, part of the partner-built Zoom plugin in anthropics/knowledge-work-plugins, names this flow Account Authorization, or Server-to-Server OAuth.